A curriculum designer knows that colleagues left feedback on his lesson plan in Claude Docs, but with the cursor in the text, Tab only indents his bullet points.

To read comments by keyboard in Claude Docs, he presses Escape to leave the text, then Tab until he reaches them, passing the list of doc tabs (the doc's sections) first if it is shown beside the text. What follows depends on the layout.

- **Comments as margin icons:** This happens in a narrow panel, which is usual beside a conversation, when page width is set to Wide, or when the doc tabs list leaves no room. Each Tab moves to the next icon, and Return opens it.
- **Comments beside the text:** Tab moves onto them once, the Down or Up arrow moves between them, and Return or Space opens one.

Inside an open comment, Return moves into the reply field and Escape closes the comment.